A file that an agent no longer needs can be taken out of a Claude Managed Agents session (beta) after the session has been created. The removal is keyed on the resource ID obtained from adding or listing, together with the session ID. This Python example adds a file and then removes it:

```python
resource = client.beta.sessions.resources.add(session.id, type="file", file_id=file.id)
client.beta.sessions.resources.delete(resource.id, session_id=session.id)
```

The underlying endpoint is `DELETE /v1/sessions/{session_id}/resources/{resource_id}`, also reachable through `ant beta:sessions:resources delete`.